The workspace is the boundary of Claude's prompt cache on three platforms: the Claude API, Claude Platform on AWS and Microsoft Foundry. On Amazon Bedrock and Google Cloud the boundary is the organization instead. No platform ever shares cache entries across organizations. When traffic for one prompt is divided among workspaces, each workspace writes and reads its own entries, so this is worth checking before blaming the prompt for a low hit rate.